An event planner's app shows a list of past agent conversations, and Sam wants readable labels such as "Spring gala seating". Labelling new sessions works, but when he reopens an old session with a new label, the old one stays.

This is the expected behavior of the `title` option in the TypeScript Agent SDK. The option is a string that sets the display title for a session:

```typescript
query({
  prompt: "Draft a seating chart",
  options: { title: "Spring gala seating" },
});
```

When a session is resumed via `resume` or `continue`, the title already persisted with that session takes precedence over whatever `title` says. To retitle an existing session, Sam has to use the SDK's `renameSession()` function, so that is what his "rename" button should call.